The `settings` source type in Claude Code's `extraKnownMarketplaces` declares a plugin marketplace inline, with no hosted marketplace repository. It takes `name` and `plugins`, and three rules apply. The `name` has to match the key the marketplace is filed under. The plugins must reference external sources such as GitHub or npm. Declaring a plugin doesn't turn it on, so you still enable each one separately in `enabledPlugins`, which is keyed by `plugin-name@marketplace-name`.